**Dialogue: two reviewers and an archive that will not download**

Mara and Tobias review plugin files for a Claude Enterprise organization that uses a customer-managed encryption key. They work through the Plugins API.

**Tobias:** I requested `GET /v1/organizations/plugins/{plugin_id}/versions/{version}/content` and got `400` with `cmek_key_network_blocked`. The version list loaded a minute earlier, though, so the API is up.

**Mara:** Those two results fit together. A version's files are encrypted with our key, so the archive download is refused while the key is unavailable. You would see either that code or `cmek_key_disabled`. Reads and lists normally go on succeeding.

**Tobias:** Then I can review from the metadata. This version has `components` set to `null`, so I was going to note that it declares no components.

**Mara:** Hold off on that. `components` is one of five encrypted fields, along with `release_notes`, `manifest_version`, `description`, and `display_name`. All five come back `null` during an outage, and the other fields are returned as usual.

**Tobias:** Is that only for the version I tried to download?

**Mara:** No. The `null` values can show up on every plugin and version in the response. Today a `null` in those fields tells you nothing about whether the author declared a value.

**Tobias:** Should I ask the author to upload it again?

**Mara:** Creating a version fails with the same `400` right now. The remedy is on the key side. After the key is restored, the download error clears and those fields stop being blanked by the outage.

**Tobias:** I'll mark the review as blocked on the encryption key and fetch the version again afterward.